The orchestrate mock workflow used by `CMA_orchestrate_issue_to_pr.py`, a Claude Managed Agents cookbook in anthropics/claude-cookbooks, has two recovery points planted in it. A recovery point here is a setback that the agent must get past on the way from issue to merged pull request. In the first, an incomplete first fix fails CI (continuous integration) with a pytest traceback. In the second, the mock reviewer-bot blocks the merge if the `slugify()` function is missing a docstring.